**Parts shipped, deadline unclear**

An account manager learns that faulty parts reached a buyer, but nobody could work out how long the company has to send notice. He fears that an entry without a deadline will sink to the bottom of the list.

The claude-for-manufacturing plugin's Quality Register page keeps it at the top. In the quality register record contract, the escape clock is the notification deadline copied from the NCR (nonconformance report) into `escape_clock`. The boolean `escape_clock_unknown` is true when parts reached a customer and no window could be computed.

A row with `escape_clock_unknown` true is sorted with the escape clocks, at the top of the page, and reads *window unknown*. The account manager will find his entry beside the rows that do have a deadline, marked with those words.